**Getting context back after compaction in Claude Code**

When Claude Code compacts a long conversation, much of the detail is lost, and a hook (deterministic code run at a fixed point) can put a short summary back. The hook's output has to reach the conversation for this to work. The setup that achieves it is a SessionStart hook configured with `"matcher": "compact"`. People often reach for PostCompact here, since it fires after compaction just as PreCompact fires before it, but PostCompact should not be used for re-injecting context.